A ban from the `modelcontextprotocol` organization and its community spaces, which may be permanent, is the possible consequence of four behaviors that disclosure does not excuse. A contributor risks it by sharing AI-generated multimedia, by leaving AI-generated comments or replies on public pull requests, issues or discussions, by sending AI-generated messages in the contributor Discord, or by filing overly verbose AI-generated issues without human editing. These four prohibitions belong to the Model Context Protocol (MCP) AI Contribution Policy.